**Hashing files from the Compliance API against the copies on our shared drive, and a few PowerPoint and PDF attachments never match. Corruption?**

Probably not corruption. claude.ai stores some chat attachments as extracted text, including some Word, PowerPoint, and PDF uploads. For those attachments the Compliance API's file content endpoint returns the extracted text, and the original file isn't available through the API. A hash of that text will differ from a hash of the uploaded document.

The behavior applies to attachments that were stored as extracted text, which is some uploads in those formats and not necessarily all of them. Write the comparison so that it doesn't assume the response is the original upload.